Five kinds of work illustrate what a team can hand to a specialized agent: on-call incidents, technology migrations, documentation upkeep, performance tuning, and regulatory auditing. Anthropic labels the matching agents intelligent on-call automation, migration and modernization specialists, continuous documentation engines, performance optimization agents, and regulatory compliance agents. They are given as examples of agents built on agentic coding platforms such as the Claude Code SDK, in the guide "Scaling agentic coding across your organization" (insights as of August 2025).